A sales representative reports to the help desk that Claude opens inside Outlook but cannot find last month's quotes in her mailbox, cannot read an attached spreadsheet, and does not edit the reply she has open. Her laptop has not been updated for a long time.

Version numbers are the thing to check. In Outlook on the web, Claude for Outlook may not be able to search the mailbox, read attachments, or change an open draft when the browser is Chrome or Microsoft Edge at version 137 or earlier. The same limits can appear in Outlook on Windows when the Microsoft Edge WebView2 Runtime is at version 137 or earlier. That runtime is the component Outlook uses to show add-ins. The technician should ask which Outlook client she uses, then see whether the browser or the WebView2 Runtime is at 137 or below.